Significantly better reasoning, along with a conversational tone that "feels much more natural even out of the box," led one company to reevaluate its entire model infrastructure after seeing how well Claude performed. That account is a customer's own judgment, given by co-founder John Wang in a testimonial that Anthropic publishes among the quotes from customer experience teams on its customer support solutions page.